**Worked example: four obstacles on a first install**

Priya is installing self-hosted Claude Managed Agents on a spare machine with Docker Compose. The stack is meant for development and consists of a server, a PostgreSQL database, and workers that run each session in its own sandbox container.

*Obstacle 1: the archive.* Her release archive has no `compose` directory. That marks it as an earlier release, which the Compose quickstart commands don't match. She asks her Anthropic account team for the current release. Had she been moving a running deployment forward, she would have followed the self-hosted upgrade guide.

*Obstacle 2: a missing variable.* `docker compose up` halts with `required variable CMA_PG_USER is missing a value`. Because the install is new, she adds this line to `.env`:

```text
CMA_PG_USER=cma_server
```

Then she runs `docker compose up --build -d` again. Someone upgrading an existing stack must not add that line, and uses the upgrade fix for a missing `CMA_PG_USER` instead.

*Obstacle 3: no server.* The server doesn't come up. It starts only after a one-time container named `migrate` has created the database tables and exited with status `0`, so the place to look is:

```bash
docker compose logs migrate
```

*Obstacle 4: a tool call that hangs.* With the server finally running, her agent answers, but its bash call never completes. This means that no worker is polling the environment. `docker compose logs sandbox` shows workers exiting with a message naming `CMA_DOCKER_SOCKET`, which happens when a worker can't reach the Docker daemon's socket. Priya sets `CMA_DOCKER_SOCKET` in `.env` to her daemon's socket path and runs `docker compose up -d` in her Compose terminal.